**New to plugins here. My upload returned `registration_pending`. Did it fail?**

Partly. The Plugins API stored your files, but the server did not finish registering the new version's skills with claude.ai. Registration is the step that makes those skills usable by members. The error arrives as a `503`, and only an upload to an unpinned plugin can return it. A pinned plugin is one whose served version changes only when someone chooses it.

To run the registration again, upload the same files once more. Expect a side effect: that upload stores one more identical version, which is normally served at once. Members can then lose the plugin, because a content scan can withhold a version.